Keeping your Docker Compose directory after a Claude Enterprise MCP tunnel compromise alters the setup of the replacement in two ways. The standard commands for preparing the deployment directory give way to a single one, run inside the reused directory:

```bash
sudo install -d -m 0700 -o 65532 -g 65532 data
```

The `.env` file also has to identify the tunnel that the Owner newly created, so before installing, put its ID in `TUNNEL_ID` and its domain in `TUNNEL_DOMAIN`.